**Q: We have solid pricing evals and solid inventory evals for our merchant agent. That covers questions involving both, doesn't it?**

It does not, according to Anthropic's guide to the anatomy of effective commerce agents (September 2026). Evals written per capability each grade only their own half, so they miss failures on combined requests. The guide's example is an operator asking "if I mark this down 15%, do I have enough stock to cover the demand?" That is a pricing question and an inventory question together. The right answer stages the markdown (proposes it for approval) with a stock projection attached, while wrong answers do one and skip the other. The advice is to write cases for requests that need two neighboring capabilities together and to grade both halves of the answer.